A production manager at a furniture factory has a log of every time a line stopped but no records of repairs or servicing. He asks whether that log is enough to identify the machines that deserve investment.

The bad actor mode of the breakdown-diagnosis skill in the Claude for Manufacturing plugin says it is not. With no maintenance history, the skill tells Claude to say the ranking cannot be produced and what would be needed, and not to substitute the downtime log alone, which describes stoppages rather than assets. Downtime events and maintenance history answer different questions. A ranking built only from stoppages misses every failure that was caught before it stopped the machine, and according to the skill that is exactly the population a good PM (preventive maintenance) programme creates. The manager needs maintenance history, live or exported, before the ranking can run.